**Content router here: every message must land in "billing", "technical" or "other". How do I stop Claude from coming up with a fourth category now that I can't seed its answer?**

Give Claude the list of labels through a feature built to hold it. On Claude 4.6 and later models and Claude Mythos Preview, seeding the answer with a partial assistant message in the last turn produces a 400 error, so classification moves to one of two mechanisms.

One is a tool: define it with an enum field, a field limited to a fixed set of values, and fill the enum with your three valid labels. The other is structured outputs, which makes Claude's response follow a schema you supply. Both are suitable replacements for prefill in a classification task.